# Troubleshooting: the Claude Code CLI and VS Code

**Symptom: the chat panel works, but the terminal can't find `claude`.**
The Claude Code VS Code extension carries a copy of Claude Code that serves the chat panel, and that copy doesn't put a `claude` command in your terminal. Install the standalone command-line interface (CLI), which is needed for every terminal, VS Code's own included. If the shell still can't locate the command after installation, verify your PATH.

**Symptom: `claude` runs, but diffs don't open in the editor.**
Two things come from a connection between the CLI and the extension: diffs open in the VS Code editor, and Claude can read VS Code's errors and warnings. The way to connect depends on the terminal you use.

- In VS Code's integrated terminal, the connection is automatic as long as the extension is installed. Open the terminal with `` Ctrl+` `` and run `claude`.
- In an external terminal, start `claude` in the folder that VS Code has open, type `/ide`, and select VS Code.

**Symptom: `/ide` prints this message.**

```text
No available IDEs detected
```

Check two conditions. The Claude Code VS Code extension must be installed, and the folder where you ran `claude` must be open in VS Code.

**You want the extension's logs, or you need to sign out.**
Open the Command Palette with `Cmd+Shift+P` on Mac or `Ctrl+Shift+P` on Windows and Linux, then type "Claude Code". Show Logs displays the extension's debug logs. Logout signs you out of your Anthropic account. Neither command has a keyboard shortcut.